After a large API bill, the developer of a board-game rules assistant decides to apply every input-trimming trick available. The assistant has three small tools and one rulebook that nearly every answer draws on heavily.

On the Claude API these techniques fall under progressive disclosure: send what the task needs and let the model fetch the rest. They are conditional, and each has cases where it should be skipped.

- Moving a reference document behind a tool is skipped when most calls consult most of it, since a document in the cached prefix is cheap.
- Tool search with `defer_loading` pays once tool schemas pass roughly 10K tokens. Below that, the search step is overhead.
- The Files API plus code execution is skipped when there is nothing to extract or compute, because the sandbox round-trip only adds tokens.

Here the rulebook stays in the cached prefix and the three tools load normally.